As part of a fire drill, a factory maintenance-manual assistant's team plans to disable its own Cloud KMS key for an afternoon. They expect the manufacturers they serve to keep working, and they figure a fallback to a different Claude model would cover any trouble.

That fallback isn't dependable. With Enterprise Frontier Safeguards (EFS), in beta (Preview on Google Cloud), a platform on Claude Models on Google Cloud (Google managed) can register its own encryption key for the encrypted records, and end customers in the project share it for each region it serves. If the key becomes unavailable, those end customers' requests can be refused within about an hour. The refusals can apply to any Claude model, including models that EFS doesn't cover, and they last until the key works again.

End customers who don't use that key are unaffected.